After Claude has looked up the weather in San Francisco, a Ruby program may want to ask about a second city within the same run of the beta tool runner. The new user message goes in between turns, handed over as a bare hash argument with no array brackets around it:

```ruby
message = runner.next_message
runner.feed_messages({role: "user", content: "Also check Boston."})
runner.run_until_finished
```

A splat of messages is the argument form that `feed_messages` expects.